**Q: We run Slack Enterprise Grid, and one channel is shared between two of our workspaces. I attached a Claude Tag bundle right on that channel, so it should win over everything else, shouldn't it?**

It won't take effect there. When a Slack channel is shared across workspaces in your Enterprise Grid, bundles attached to the channel don't apply, and bundles attached to its workspace don't apply either. Moving the bundle from the channel's page up to the workspace's page therefore won't fix it.

This is an exception to how Claude Tag normally stacks bundles, where a channel gets what applies on the **Slack** page, its workspace, and the channel itself. It also differs from a Slack Connect channel shared with another company, where directly attached bundles do apply once Claude is turned on in the channel.